# When a Claude Code turn ends in an API error: the StopFailure hook

Hooks in Claude Code are user-defined handlers, such as shell commands or HTTP endpoints, that run automatically at points in a session and receive JSON describing the event. A turn that finishes normally fires the `Stop` event. A turn that ends because of an API error fires `StopFailure` instead, and `Stop` doesn't run.

`StopFailure` suits logging failures, sending alerts, and taking recovery actions. It has no decision control. Claude Code ignores what the hook outputs and the code it exits with, and `terminalSequence` is the one exception.

On top of the common input fields, the hook gets up to three more:

```json
{
  "session_id": "abc123",
  "hook_event_name": "StopFailure",
  "error": "rate_limit",
  "error_details": "429 Too Many Requests",
  "last_assistant_message": "API Error: Rate limit reached"
}
```

The `error` field names the error type, and it is the value that a matcher filters on. It takes one of eleven values: `rate_limit`, `authentication_failed`, `oauth_org_not_allowed`, `account_on_hold`, `billing_error`, `invalid_request`, `model_not_found`, `server_error`, `max_output_tokens`, `cloud_credential_error`, or `unknown`. An HTTP `529` overloaded response arrives as `server_error`.

The other two fields are optional. `error_details` adds more information when there is any, as with `"429 Too Many Requests"` above. `last_assistant_message` has a different meaning here than on neighbouring events. For `Stop` and `SubagentStop` it holds Claude's conversational output, while for `StopFailure` it holds the rendered error text shown in the conversation, which is the API error string itself.